**Stage 5 (Deploy) and the PR review play**

Stage 5, Deploy, in Anthropic's AI-native SDLC playbook rests on three statements: review runs in both directions, governance is enforced as the agent acts, and the agent does everything up to the production gate and nothing past it. In the stage's pull request (PR) review play, Claude reviews incoming PRs against the organization's policies and addresses review comments on its own PRs. All PRs get an identical set of review passes with findings ranked by severity, which lets humans focus on intent and risk.